Priya builds an evaluation harness in Java for a publishing house, comparing Claude models on editing tasks. She wants to add two newer models to the lineup, but the SDK release her project uses, from early November 2026, has no knowledge of them.

Version 3.7.0 of the Anthropic Java SDK, released on 2026-11-09, added `claude-fable-5-2` and `claude-mythos-5-2`. A project on 3.6.0 (2026-11-05) or earlier predates both, so Priya raises the dependency to 3.7.0 or later and adds those two identifiers, spelled exactly so, to her model list.

Should she later extend the comparison to `claude-opus-5-6` or `claude-sonnet-5-6`, the minimum version is higher. Those two models were added in version 3.26.0 (2026-12-21), so 3.7.0 covers the Fable and Mythos pair but not them.